**Setup for the Claude document transcription notebook**

*What do I install and import to run the Claude Cookbook transcription notebook? Which model?*

The notebook "How to transcribe documents with Claude" (published March 3, 2024) is written in Python and installs two packages, `anthropic` (the Anthropic Python SDK) and `IPython`. The first line below is a notebook install command, and the rest creates the client and picks the model:

```python
%pip install anthropic IPython
import base64
from anthropic import Anthropic
client = Anthropic()
MODEL_NAME = "claude-opus-5-5"
```

`base64` is imported to encode image files before they are sent, and `IPython` supplies the `Image` helper that displays each picture in the notebook. Every request in the notebook uses `claude-opus-5-5` through the `MODEL_NAME` constant.